**A manual, a screenshot and a sales dataset: three uploads, three blocks**

Picture three files stored through the Claude Files API. The product manual is a PDF (`application/pdf`), so a Messages API request references it in a `document` block, which also takes plain text (`text/plain`). The screenshot is `image/png`, one of four image types alongside `image/jpeg`, `image/gif` and `image/webp`, and it belongs in an `image` block. The sales dataset is meant for data analysis and visualization. Datasets and other files, whose MIME type varies, go in a `container_upload` block, which delivers them to the code execution tool.